Running a twelve-person startup, Kenji wants to get his team comfortable with an AI assistant but has no time to design training from scratch. He hopes someone has already shared theirs.

The venture capital firm Airtree published its internal onboarding course for Claude Cowork, the tool that gives Claude access to local files and lets it complete tasks autonomously. The course is in Airtree's Open Source VC library, released so any team could use it. Partner Jackie Vullinghs told Anthropic the library rests on a simple idea: "anything that helps founders shortcut company-building firsts is worth sharing openly." Internally, Airtree's Data Lead had built a one-hour course tailored to the firm's functions. It started with the basics, connected tools the team already used, and built up to creating Skills, which automate routine tasks.